Mariam keeps the books for a small crypto fund. Her wallets were registered in Tres Finance yesterday, and she now wants the platform to fetch what those wallets hold on the blockchain. She works in Claude Code and wonders which tool handles that.

The tool is `tres-data-collection-commit`, a skill in the TRES Finance plugin for Claude Code, which is published in the anthropics/claude-plugins-community GitHub repository. The skill triggers on-chain data collection, which Tres Finance calls a "Commit", for wallets that have already been onboarded.

It has one compatibility requirement: the TRES Finance MCP must be connected, at https://ai.tres.finance/mcp. The skill reaches Tres through that MCP's tools. Once it is connected, Mariam can type a request such as "Collect the data for my wallets" to start the skill.